# Decision guide: self-hosted or hosted browser for the browser toolset

The Anthropic Python SDK ships no browser driver for its browser toolset, `browser_toolset_20260801`, so your driver can reach a browser you run yourself or one that a provider hosts. Three questions separate the two.

**Who controls isolation and the network?** Running the browser yourself makes isolation your job: one container or VM per session, a fresh profile, no credentials, no mounts beyond the upload roots and the download directory, and no filesystem shared with other tools the model can call. Keep the model loop, the toolset and the API key outside. With a hosted browser, isolation and egress rules are the provider's, so a request that your driver's interception misses can reach whatever the provider's network can.

**Does the task upload files?** The `file_upload` member lets the page the model is browsing read files from the browser host.

- If no uploads are needed, leave `file_upload` off on either kind of browser.
- If they are, pass a `file_policy`, which is a `BetaFilePolicy` such as `BetaLocalFilePolicy`. Without one, uploads are refused and download paths stay hidden.
- A hosted browser cannot mount your upload roots. Refuse path uploads and use `document_ids`, or check paths where the browser runs.

**How will calls reach the browser?** You can override members one at a time, or override `execute(context, name, input)` and skip `super()` to forward every call to a remote browser. Calling `super().execute(...)` instead wraps code around every call. Either kind of `execute` override marks all members as served, so the model is offered every member that is on by default, and you must disable the unserved ones in `configs`. The hook runs after the policies and `confirm`, which leaves any input you alter there unchecked.